**Troubleshooting: retrieving a Message Batch on Claude Platform on AWS returns an error**

*Symptom.* A call to the Retrieve a Message Batch endpoint of the Message Batches API returns an error status instead of HTTP 200.

*Read the error code first.* Look in the response body at `error.details.error_code`. Two codes are listed for this endpoint, and both arrive with HTTP status 400:

- `claude_code_key_creator_not_member`
- `organization_on_hold`

Because they share a status, the number 400 cannot tell you which one occurred, and the value at `error.details.error_code` can. The list is not exhaustive of failures: like any Claude API method, this endpoint can also return the general HTTP errors.

*Compare your request with the reference form.* On Claude Platform on AWS, the request is signed with SigV4 (AWS Signature Version 4):

```bash
curl https://aws-external-anthropic.$AWS_REGION.api.aws/v1/messages/batches/$MESSAGE_BATCH_ID \
    -H 'anthropic-version: 2026-10-21' \
    --aws-sigv4 "aws:amz:$AWS_REGION:aws-external-anthropic" \
    --user "$AWS_ACCESS_KEY_ID:$AWS_SECRET_ACCESS_KEY" \
    -H "x-amz-security-token: $AWS_SESSION_TOKEN" \
    -H "anthropic-workspace-id: $ANTHROPIC_AWS_WORKSPACE_ID"
```

Check that the region appears in both the hostname and the `--aws-sigv4` string, that `--user` joins the access key ID and the secret access key with a colon, and that the session token travels in `x-amz-security-token`. Confirm as well that each environment variable is set.

*Check the header names.* The endpoint accepts `anthropic-version` and `anthropic-workspace-id`, each an optional string. The AWS command above sends both, with the workspace ID taken from `ANTHROPIC_AWS_WORKSPACE_ID`.